Community grants in New Zealand come from several types of body, including councils, community trusts, gaming trusts, foundations and government programmes. Someone who wants an AI to search across all five of those types can use All Too Human's free database of funders, which is reached through the Claude marketplace plugin Community Funding NZ.